A customer support bot keeps its conversations on a message thread. When Claude declines a reply, the developer wants to retry on a different model and is unsure which parts of the request may differ.

With Resumable Messages (beta, header `resumption-2026-10-08`), a retry on another model sets `resumption.token` to the refusal's token. Apart from `resumption`, the request may change the same fields that a fallback credit retry may change. The fallback credit list of fields that must match shows them in the rows "Can change" and "Can be removed, not added".

The thread needs its own handling. The bot must send the full conversation, either in a new create request or in a request without `thread`. Both rules apply whether the other model takes over the turn or starts it again.